**Q: A colleague told me the Dynatrace MCP Server plugin had three tools with "Davis" in the name, one for chat and two for analyzers. Is that accurate?**

Yes, your colleague's count matches. The Claude marketplace listing of the Dynatrace MCP Server shows three Davis tools, meaning tools whose names contain `davis`. The chat tool is `chat_with_davis_copilot`, and the two analyzer tools are `list_davis_analyzers` and `execute_davis_analyzer`, whose names refer to listing analyzers and running one. All three belong to a package that is deprecated and no longer maintained. Its deprecation notice recommends Dynatrace-for-AI + dtctl for local development in tools such as Cursor or Claude Code, and the Dynatrace Remote MCP Server for agent-to-agent use cases such as GitHub Coding Agent.